The time to save agents' recent results is while the new release of self-hosted Claude Managed Agents (the one you upgraded to, or simply the running release when no rollback is involved) is still up. Replacing the database with a backup loses outputs that were written after that backup was made. Download whichever of those you need before the restore. The items at risk in this way are Files API outputs.